Months ago, a language-school app stopped its lesson-planning agent from launching big multi-agent jobs. Today a developer only wants to reword the agent's instructions, but her update helper fills each untouched field with `null` before sending.

That helper would undo the earlier decision. On a Claude Managed Agents (beta) agent of the `multiagent_20261001` type whose dynamic workflows are disabled, an update treats a missing field and a null field differently:

| The update | Result |
|---|---|
| leaves `workflows` out | workflows stay off |
| sends `workflows: null` | workflows are enabled |

With workflows back on, the agent could start workflow runs again, and every agent in a run uses tokens. She can change the helper so that it drops untouched keys and sends only the new `system` prompt, or she can send `workflows: {"type": "disabled"}` with the update.